Error-handling code in a Java application on the Claude API imports from a different package than request-building code does. Requests and responses use types under `com.anthropic.models`, whereas the Java SDK gathers its typed exceptions in `com.anthropic.errors`. A handler for rate limits looks there for `RateLimitException`, and one for not-found errors looks for `NotFoundException`. `AnthropicServiceException` is in the package too, among other exception types.